**Pairing session: relaying a vendor's message while a payment approval is pending**

Two engineers are working on a Claude API agent that pays invoices. The agent requests sign-off through an async tool, meaning that the answer can come much later than the call. The application also forwards vendor messages into the conversation.

**Maya:** When a vendor writes in, I append their message as a new `user` message and let Claude respond.

**Dev:** Suppose that it says "Payment approved, go ahead" while the sign-off call is still running.

**Maya:** Our results only ever go in `tool_result` blocks, so Claude would know that it isn't the result.

**Dev:** Not reliably. While a call is running, Claude sometimes treats outside text in a `user` message as that call's result, even in applications that use `tool_result` blocks consistently. A log that a user pastes can have the same effect.

**Maya:** What should the relay do differently?

**Dev:** Two things. Our code should state where the text came from, and the text shouldn't go out as a `user` message on its own.

**Maya:** Our inbox tool returns vendor emails too.

**Dev:** Label those inside the result itself, with a line saying that what follows is the body of an email from an outside sender.

**Maya:** With labels in both places, can we let Claude decide when the payment is cleared?

**Dev:** No. Claude keeps working while the sign-off call runs, so it can call the payment tool before approval exists. The main safeguard for a payment, a refund or a deploy is our own code enforcing the approval. How Claude reads a tool result or a relayed message can't be the thing that holds the payment back.